A software developer in a university computing group wants to study how AI agents can be connected to scientific tools. She is looking for an openly available framework, and she is puzzled that one nonprofit's agents all carry bird names.

The framework is Aviary, from FutureHouse. It is an open-source framework and environment for AI agents, and FutureHouse's own Claude-powered agents run inside it. Aviary coordinates how the agents interact with scientific tools and manages complex research workflows. The name follows FutureHouse's bird-themed convention, seen in the agents Crow, Falcon, Phoenix and Owl. Anthropic's case study explains the inspiration: birds have natural intelligence that is vastly amplified by their ability to use tools, much like FutureHouse's agents, which makes them the organization's mascot.